Impeachment is one of the topic groups that the `deposition-prep` skill, in Anthropic's claude-for-legal litigation-legal plugin, builds into a deposition outline. It is conditional, meant for a witness who is hostile or who contradicts. The material is of two kinds: prior inconsistent statements, drawn from documents, prior testimony or declarations, and documents that contradict what counsel expects the witness to say.